Only some `GET` and `HEAD` requests get through to a particular group of hosts from a `limited` Claude Managed Agents (beta) cloud sandbox, and an `allowed_hosts` entry does not change that. This departs from the usual rule, under which an allowed host can receive any request, uploads included. The group is Go's module services and sites, for example `proxy.golang.org`, `goproxy.io` and `go.dev`.